**Who refreshes an agent's access to an MCP server?**

Developers whose agents authenticate to an MCP server as themselves write no refresh logic. Anthropic handles the token lifecycle: the initial request goes out at the moment a call first requires a token, and a fresh request follows whenever expiry approaches or a 401 comes back from the MCP server. This applies to Claude Managed Agents sessions that use a `wag` vault credential, the credential type behind workload authorization grants, which are in beta and available by request.